After swapping the order of two inputs and dropping an old option from a shared Claude Code shortcut, Tomás worries that the analysts who run it each morning will type it the old way without noticing that anything changed.

A sample changelog comment in the plugin-dev plugin's command-development skill shows how to flag this inside a slash command file. Each incompatible change gets the prefix "BREAKING:". A MIGRATION NOTES block then sets the old invocation next to the new one and names the replacement for the removed flag:

```markdown
  v2.0.0 (2025-01-01):
    - BREAKING: Changed argument order
    - BREAKING: Removed deprecated --old-flag

MIGRATION NOTES:
  From v1.x to v2.0:
    Old: /command arg1 arg2 --old-flag
    New: /command arg2 arg1

  The --old-flag is removed. Use --new-flag instead.
```

With both forms written out, an analyst can compare what they used to type with what they type now. Tomás fills in his own command name, versions and flags.